# Driving and non-driving dimensions in parametric CAD

A parametric CAD model is built from dimensions that other geometry depends on. A dimension of this kind is said to be *driving*. If `wall_thickness` is a driving parameter and it changes from 3mm to 4mm, every feature defined relative to it regenerates automatically, including fillets, ribs and mounting bosses. The design-space-explore skill in Anthropic's Claude for Manufacturing plugin relies on this behavior, because it generates design variants by varying the parameters that an engineer names.

Appearance in the model tree is an unreliable guide, since a dimension can look like a parameter and still control nothing. Two cases show how this happens:

- A hole pattern is positioned by a sketch constraint that ignores the "hole_spacing" parameter, although the engineer believes that parameter controls it.
- A fillet radius is hard-coded on one feature and parametric on another feature of the same name.

In both cases the model looks parametric in the tree and is not. The fault stays hidden until variant generation is already running.

The skill's reference on the subject states that "Many real production models are not properly parametric." It declines to treat this as an edge case to be handled gracefully and calls it the single biggest practical risk in the skill.

For this reason the skill has a step called the parametric check, and it places that step before generation, not after it. Everything else in design-space-explore assumes that the CAD model can do what is about to be asked of it. The parametric check is where that assumption is tested.